`sampling/createMessage` is the Model Context Protocol (MCP) request by which a server asks for a language model generation while processing a client request. In protocol version `2026-07-28`, the server delivers it inside the `inputRequests` field of an `InputRequiredResult`. The client then retries its request and returns the sampling result inside `inputResponses` on that retried request. Sampling is deprecated as of the same protocol version.